**Comparison: scripts, workflows and agents**

Anthropic's guide "Building Effective AI Agents" sets AI agents against two more fixed ways of getting work done. The differences come down to when the steps are decided and what decides them.

| Approach | How the steps are determined, according to the guide |
|---|---|
| Traditional automation | Rigid prewritten scripts map every step in advance. |
| Traditional workflow | Predefined code paths orchestrate the AI interactions. |
| AI agent | The agent keeps dynamic control over its decision-making and adapts to environmental feedback and intermediate results. |

In practice, the guide says, an agent sizes up the task, picks suitable tools, tries an approach, evaluates what happened and changes strategy when needed. Its analogy is a skilled employee working through a project that is unfamiliar.

The difference matters most when exact steps can't be predetermined. For scaling complex operations of that kind, the guide calls agents particularly valuable, and it lists incident response, data analysis, customer onboarding flows, and development workflows in which automated testing creates feedback loops for iterative problem-solving.

Tines is the guide's example from security work. Tines is a workflow orchestration and automation platform for security and IT teams, and it built agentic workflow systems with Claude. Its agents deal with workflow logic dynamically, during execution. The guide reported that this collapsed complex multi-step security operations into single-agent operations, corresponding to a 100x time-to-value improvement.